`/marketplace/app/event_subscription/{eventSubscriptionId}` is the Zoom Marketplace API path that addresses one event subscription by its ID. The Zoom plugin's reference in Anthropic's knowledge-work-plugins repository lists two methods for it, both under the App tag. A PATCH request subscribes an event subscription, and a DELETE request deletes an event subscription. Their operation IDs follow the paths here:

```
PATCH  /marketplace/app/event_subscription/{eventSubscriptionId}   subscribeEventSubscription
DELETE /marketplace/app/event_subscription/{eventSubscriptionId}   deleteEventSubscription
```